**Telling organization-enabled plugins apart when names are masked**

Suppose an organization's backend receives several Claude Code plugin loaded events whose names all read `third-party`. The origin of each plugin is still visible: the value `org` marks one enabled by managed settings (the administrator's enforced configuration), and `user-local` marks any other third-party plugin. Further values exist beyond these examples. The OpenTelemetry field carrying this information is `plugin.scope`, and it is reported regardless of the name masking.